Chain 5 of the Claude for Manufacturing plugin, supplier escape to alternate source, measures three points in order: escape detected, supplier-caused determination, and RFQ (request for quotation) issued. The `root-cause-capa` skill stamps the middle one, at the moment the supplier-caused flag is raised for approval. According to the skill, this stamp is easy to omit and impossible to reconstruct afterwards. Without it, investigation time and the sourcing handoff collapse into one undifferentiated number.